An engineering manager reviews Claude Code's OpenTelemetry events to see what auto mode's classifier decided. For one developer's session, many `Bash` events have no verdict at all, and she suspects a broken exporter.

The exporter is fine; the session ran in Code Mode, the experimental feature in which Claude writes JavaScript that makes several tool calls in one step. In auto mode, the classifier reviews the code, not each tool call, so a call covered by that review has no `classifier_verdict`. She takes the call's `request_id` and looks at the `tool_decision` events of the `REPL` tool, which runs the code, that share it. The verdict is there. If more than one such event matches, the events don't show which piece of code made the call. Code Mode with OpenTelemetry events on needs v2.1.329 or later.